Kitchen tablets at a food truck fleet answer stock questions from an ordering agent. While reading the event history, the developer finds a reply in the app's own style, marked as an error, that the app never sent.

The server wrote it. In Claude Managed Agents (beta) with async tools, the stock lookup is a custom tool, one that your code answers. When the server closes a call to a custom tool, it writes the result itself as a `user.custom_tool_result` event with `is_error` set to `true`. The `user.` prefix therefore doesn't prove that your code produced the event.

If a tablet replies late, that answer has no effect on the closed call. The thread can still go `running` and then idle again, so the app shouldn't read that status change as a sign that the agent received the stock count.